Rolling back Claude Desktop's migration to Claude Enterprise returns every user to the cloud provider. The administrator restores the earlier configuration, and that includes Claude Code's managed settings, which are separate from Claude Desktop's own configuration. If users were able to switch between the cloud provider and Claude Enterprise, two more values go in the policy or profile: `deploymentMode` set to `3p` and `disableDeploymentModeChooser` set to `true`. After that, Claude opens with the cloud provider for everyone.